Priya, a product manager at a travel booking startup, is filling in a spreadsheet that compares three Claude models for an itinerary assistant. One "price per token" column isn't enough, because the Claude API bills four kinds of tokens at different rates: regular input, cache writes (storing a prompt prefix for reuse), cache reads (reusing it) and output.

The Claude Cookbook's latency optimization notebook uses these list prices, in dollars per million tokens, as of October 16, 2026:

- Claude Opus 5.5: input $4.00, cache write $5.00, cache read $0.20, output $20.00
- Claude Sonnet 5.5: input $2.00, cache write $2.50, cache read $0.10, output $10.00
- Claude Haiku 5.5: input $0.10, cache write $0.125, cache read $0.01, output $0.50

She gives each model four columns and writes that date beside them, since the figures are the list prices of that day.